Having set a 60-day limit on permissions for recurring jobs, administrator Ingrid is about to tell her team that everything they ever approved will lapse in two months. That announcement would be wrong.

In Claude Desktop on 3P (2.7032.0 or later), `mcpScheduledTaskApprovalLifetimeDays` limits standing MCP tool approvals on scheduled tasks and a Claude tab task's approval to delete files in a folder. It doesn't cover folder access, browser, and other built-in tool approvals, which never expire. The account-wide **Always allow** and **Allow for all tasks** grants in the Claude tab never expire either. Of the two keys, `mcpPersistentAlwaysAllowEnabled` is the one that affects those grants.

Ingrid's setting does reach one of the grants in part. While the key is set, scheduled runs don't use an **Allow for all tasks** approval for a plugin's own server or for a write tool of the built-in Microsoft 365 connector.